A policy analyst at a trade association has a familiar afternoon routine: read the agent's tidy, footnoted brief, notice that one topic got two thin sentences, find a quote that doesn't match the page it came from, spot a press release cited where the original filing belongs, and prompt again. Most of his comments could have been written before the agent started.

That manual review loop is what Outcomes in Claude Managed Agents (beta) replaces. Outcomes targets work that looks done but carries flaws such as thin coverage, drifting quotes and weak citations. He writes those recurring comments once, as a rubric stating what "done" means and how to verify it. A separate grader agent checks each draft against the rubric and returns the gaps to the writer agent, which revises. The cycle repeats until the brief passes or reaches a cap he sets.